**Q: If I use the Klaviyo Skills – Automations.app plugin to draft a newsletter, I'm assuming I just get the wording and have to sort out who receives it separately. Is that right?**

That assumption is too narrow. The relevant skill in this Claude marketplace plugin is `klaviyo-campaign-drafts`, and its listing says it drafts a Klaviyo email campaign or newsletter with more than the text. Alongside the copy, the draft covers targeting and exclusions, so both who should receive the email and who should be left out are part of it. The listing also names dynamic fallback and pre-send QA, the quality check done before sending, among the things included.